Three dates in 2026 removed four Claude 3-series models from the Claude API. Apr 20 took `claude-3-haiku-20240307`, or Claude Haiku 3. Feb 19 took two: `claude-3-5-haiku-20241022` (Claude Haiku 3.5) and `claude-3-7-sonnet-20250219` (Claude Sonnet 3.7). The earliest, Jan 5, took `claude-3-opus-20240229`, known as Claude Opus 3. Timing on Amazon Bedrock and Claude Models on Google Cloud (Google managed) is set by those platforms.